The complexity limits for structured outputs and strict tool use are higher on Claude Sonnet 5.6 than on Claude 5.5 and earlier models. A single request can include 256 strict tools (tools marked `strict: true`), up from 20. The caps on optional parameters and on union-type parameters don't apply to Claude Sonnet 5.6 at all. Only the complexity limits are relaxed, and the other JSON Schema limitations remain in force.